**Q: How often can I hit the Claude usage and cost endpoints?**

Once per minute is the supported rate for sustained polling of Anthropic's legacy Usage and Cost API (`/v1/organizations/usage_report/messages` and `/v1/organizations/cost_report`). Going faster is acceptable for short bursts, such as downloading the pages of a paginated result one after another. If a dashboard needs frequent updates, cache the results and serve its refreshes from the cache. Faster polling gains little anyway: usage typically appears within about 30 minutes after a request completes, sometimes later, and cost data is daily, with each UTC day appearing only after it ends.